**Decision Guide: Which Turbooffice Skill Covers the Request?**

The Turbooffice plugin for Claude divides real estate work in TurboOffice among skills that include account, agreement-terms, cma, contract, deal and forms. The questions below separate four of them by asking what the request is about.

*Is it about your own account and not about a deal?* That is the area of the account skill. It covers the plan, the trial and what it costs, who pays for it and what is limited. It also covers setup that is still open, such as association forms (GAR is one example), a license or the AI assistant.

*Is it about how a deal is priced or how long its agreement runs?* Those matters belong to agreement-terms. This skill moves a listing or a buy deal to another pricing plan, adjusts its commission or a fee, and extends or shortens the listing or engagement period.

*Is it about an offer that already exists?* The contract skill handles that offer, whichever side it came from, and everything done to it afterward. A change to the offer's terms falls here whatever the request calls it, as in "move closing on the Brooks contract to Aug 19".

*Is it about the deal itself, its clients or its photos?* Then the deal skill applies. It archives a deal or takes it out of the archive, moves it between stages (under contract included) and changes a listing's list price.

One boundary is easy to miss: moving a deal to the under-contract stage is deal work, while changing a closing date on an existing offer is contract work.